**Q: We never ran Helm; our MCP tunnel for Claude Enterprise went in with plain `kubectl apply`. The renewal steps offer Helm or Docker Compose, so which am I?**

Use the Helm instructions. When you renew your own server certificate on an install deployed with Argo CD or with `kubectl apply` (Kustomize counts too), you follow the Helm version of a step wherever your tool has no instructions of its own.

In practice, writing the new `tls.crt` and `tls.key` means updating the `tunnel-tls` Secret that `serverCertSecret` names, as on Helm. The Helm commands assume the name `mcp-tunnel`, so an install with another install name substitutes its own.